`GetThreadID()` is called on an incoming `IChatMsgInfo` message in the Windows chat example of the Zoom plugin for Claude to check whether a Zoom Meeting SDK chat message is a threaded reply. The example treats the message as threaded when the returned ID is both non-null and non-empty, and then prints it:

```cpp
const zchar_t* threadId = chatMsg->GetThreadID();
if (threadId && wcslen(threadId) > 0) {
    std::wcout << L"  Thread ID: " << threadId << std::endl;
}
```